**Q: Is there any catch to putting our customer-managed key on the default workspace? We're a Legacy ZDR org on Claude Platform, and it looks like the simplest place to start.**

There is one, and it reaches beyond the people who asked for the key. If you attach a customer-managed encryption key (CMEK) to the default workspace, you can't turn off data retention there. That holds even for requests from people who didn't choose a workspace. In an organization on legacy zero data retention (Legacy ZDR), you can instead switch a different workspace to Standard data retention (30 days) and attach the key to it, while your other workspaces keep Legacy ZDR.